An administrator who adds the organization's own encryption key on a Monday morning can't assume that the key is active by lunchtime. On Claude Enterprise, the delay between adding a key and the key taking effect can be as long as a day. Anything written during that wait comes before the key takes effect, so it falls under Anthropic's key. The feature with this delay is customer-managed encryption keys (CMEK).